Adapting a curl request that lists Managed Agents sessions from `api.anthropic.com` to Claude Platform on AWS or Google Cloud (Anthropic managed) means changing the URL and the authentication. Two lines carry over untouched in Anthropic's examples for the Claude API's beta List Sessions endpoint. One sets the API version to `2026-10-21`, and the other names the beta `managed-agents-2026-04-01`.

```bash
-H 'anthropic-version: 2026-10-21' \
-H 'anthropic-beta: managed-agents-2026-04-01'
```

Those headers are `anthropic-version` and `anthropic-beta`.